Ines wrote a script that sends a trace to her team's collector using the exporter settings in her shell. Run by hand, it works. Run automatically by Claude Code, it still finds most of her variables, but those settings are gone.

Claude Code runs the script as a hook, a user-defined command triggered at a lifecycle event. A hook process inherits the parent environment, which explains why most variables arrive. Claude Code removes some of them first, including the `OTEL_*` exporter variables and `CLAUDE_CODE_OAUTH_TOKEN`. Hooks from some official Anthropic plugins can get that token as `ANTHROPIC_AUTH_TOKEN`, an exception that doesn't cover a hook Ines wrote herself.

Her script therefore can't rely on inheriting `OTEL_*` values and has to supply its exporter settings itself. These variables aren't the complete list of removals, so another missing variable may have the same cause.